**What will I actually be able to do after AI Fluency for Scientists?**

The beta course on Claude Academy sets out three outcomes. First, you learn to get help analyzing sensitive data without sharing the data itself. Second, you learn to ask for answers that you can check, meaning answers that show the code, the assumptions and the sources behind them. Third, you learn to hand off an entire workflow and to test whether you can trust the result. That last skill addresses a limit of ordinary chat, where you direct every step and the AI saves you time only while you are present.